Kofi manages partnerships at a workforce software company. A colleague asks him whether Claude's connection to their payroll platform does anything beyond pay runs, such as granting approval to a partner or calling off a setup that was started.

The platform is Check, a US payroll infrastructure platform, and the Check server links Claude to the Check Payroll API. Among the tools in its Claude marketplace listing are three whose names speak to the question:

```
authorize_employee_partner
authorize_integration_partner
cancel_implementation
```

Two of them are authorization tools, one named for an employee partner and one for an integration partner. The third, `cancel_implementation`, is distinct from `cancel_payment`, another tool in the same list. The listing supplies these names without descriptions. Kofi can point his colleague to the separate sandbox endpoint, which is available for safe testing.